Porting a basic Messages API request from one Anthropic SDK to another keeps the same three inputs: which model to use, the maximum number of tokens, and the messages. The name of the token limit is one thing that changes. Java sets it with a method on `MessageCreateParams.builder()`:

```java
MessageCreateParams.builder()
    .model(Model.CLAUDE_OPUS_5_6)
    .maxTokens(1024)
    .addUserMessage("Hello, Claude")
    .build()
```

That example targets Claude Opus 5.6. PHP names the limit `maxTokens`, Go and C# name it `MaxTokens`, and Python, Ruby and TypeScript name it `max_tokens`.